The log of a grant-application helper shows the same line, "generation failed", for two different problems. Some drafts stop partway, and some requests are declined. The nonprofit's Rust developer needs to know which remedy applies to which.

With the Claude API Rust SDK (the `anthropic` crate, in beta), `message.stop_reason` on the response distinguishes them, using `StopReason` from `anthropic::types::messages`.

When the value is `Some(StopReason::Refusal)`, the model refused, and `message.stop_details` is the field to inspect. It can be logged with `eprintln!("Refused: {:?}", message.stop_details)`.

When the value is `Some(StopReason::MaxTokens)`, the reply was cut off at the token limit, and the request needs a larger `max_tokens`. That is the third argument of `MessageCreateParams::new`, after the model and the messages.

A refused reply should not be added back to the conversation with `add_message()`.